Marisol manages a portfolio of office subleases, and her developer built her a summarizer on the Claude API. It asks Claude for "the main ideas", so she still opens each agreement to check whether parking is included or who pays utilities.

The better fit is domain-specific guided summarization, in which the prompt names the values that matter for one known document type. The Claude Cookbook summarization guide (published August 7, 2024) shows it in Python as `guided_sublease_summary`, which defaults to `claude-sonnet-5-5`. Its prompt lists six aspects:

```text
1. Parties involved (sublessor, sublessee, original lessor)
2. Property details (address, description, permitted use)
3. Term and rent (start date, end date, monthly rent, security deposit)
4. Responsibilities (utilities, maintenance, repairs)
5. Consent and notices (landlord's consent, notice requirements)
6. Special provisions (furniture, parking, subletting restrictions)
```

This approach is most relevant when you already know which values you want extracted, as Marisol does.